Shoppers on a grocery app type a question into a chat box and leave if the answer is slow. The developer prototyped the chat on Claude Fable 5.2 and now wants to know which model would respond more quickly.

Each Claude model has a comparative latency rating, which ranks its speed relative to the current lineup. Claude Fable 5.2 and Claude Opus 5.6 are both rated Moderate. Claude Sonnet 5.6 is rated Fast, and Claude Haiku 5.5 is rated Fastest. Moving from Claude Fable 5.2 to Claude Opus 5.6 stays within the same rating, so the candidates for a speed gain are Claude Sonnet 5.6 and Claude Haiku 5.5.

The ratings are relative labels and give no response times. Actual latency depends on prompt length, output length, and thinking effort, so the developer should time each candidate with the app's real prompts, answer lengths, and effort setting.